Before a ski resort launches its Claude API tool for summarizing snowpack observations, the operations lead asks whether the patrol can skip reading the raw data. The developer has already applied every recommended safeguard against hallucinations, which are outputs that are factually incorrect or inconsistent with the given context.

The answer is no. The techniques for Claude are allowing it to admit uncertainty, grounding responses in direct quotes, verifying with citations, chain-of-thought verification (reviewing summarized reasoning in `thinking` blocks), best-of-N verification (comparing repeated runs of one prompt), iterative refinement (checking outputs through follow-up prompts), and external knowledge restriction (using only provided documents). They significantly reduce hallucinations, but they do not eliminate them entirely.

Critical information should always be validated, especially for high-stakes decisions. Opening a slope is such a decision, so the patrol checks the summary against the observations first.